**My dashboard counts `null` labels as "no classification." Reasonable shortcut?**

It will mislead you. When `purview_sensitivity_labels` is `null` or missing in a Claude Compliance API response, Anthropic recorded no answer for that file. The file may still carry a Microsoft Purview sensitivity label.

Several things can produce the gap: the organization doesn't get labels (those on a HIPAA-ready Enterprise plan are one example), the upload happened before labels were on, or the file was added in one of the ways that leave no recorded answer. Put these files in an "unknown" bucket instead, and check the Activity Feed, which might show the label. Label reporting is a beta for Claude Enterprise organizations.